# Following One Request Through the `anthropic` Python SDK 1.x

Tracing a call from header assembly to response handling shows where 1.x of the `anthropic` Python SDK differs from 0.x.

**Headers are merged.** Values from `default_headers`, `extra_headers`, `with_options(default_headers=...)` and `ANTHROPIC_CUSTOM_HEADERS` are combined case-insensitively. A later `x-label` replaces an earlier `X-Label`, so only one of them is sent. An application that relied on delivering both sends a single comma-joined value:

```python
extra_headers = {"X-Label": "alpha,beta"}
```

**The request travels over `httpx2`.** This maintained fork has taken the place of `httpx` as the HTTP layer. Tools that mock or observe traffic by patching `httpx`, namely `respx`, `pytest-httpx`, `vcrpy`, OpenTelemetry and Sentry, must be covered by `httpx2.alias_httpx()`, which is called at the top of an application entry point.

**A raw response is read with methods.** For a result obtained through `.with_raw_response`, `.text()` stands in for the old `.text` attribute and `.read()` for `.content`. Type hints that mention `LegacyAPIResponse` are replaced. The async client adds a rule: `parse()`, `json()`, `text()` and `read()` are all awaited.

```python
async def payload(raw):
    return await raw.json()
```

**A Bedrock stream is filtered.** When streaming from Bedrock, the SDK skips event types that it does not know, where 0.x yielded them. The one known case is the `amazon-bedrock-invocationMetrics` frame. A branch that discarded the frame can be deleted, while code that read invocation metrics from it loses them on 1.x. The SDK asks users in that position to open an issue.